Whether a user enters a Zoom meeting from a web page as participant or host is recorded in a `role` field, where 0 stands for participant and 1 for host. That field travels with the `meetingNumber`, the app's `sdkKey` (newer apps use `clientId`), and three time values: when it was issued (`iat`), when it expires (`exp`), and the token expiration (`tokenExp`). Together they make up the JWT signature that the Zoom Meeting SDK for Web obtains from a backend, as described in the Zoom plugin's `zoom-meeting-sdk-web` skill.